The form at https://claude.com/form/claude-managed-agents is where developers request access to a research preview inside the Claude Managed Agents beta. Two features sit behind that request: MCP tunnels and dreaming. Being able to use Anthropic's managed agent harness in beta is therefore not enough to turn them on, because their preview is more limited than the beta that contains it.